An account manager at a logistics firm gets conflicting pictures of the same client. The sales record looks healthy, the help desk shows a run of complaints, and a remark from last month's call sits in nobody's notes. He wants answers that take all of it into account.

The Cora plugin for Claude addresses this with a component called the Account Brain. According to Cora's listing in the Claude Marketplace, the Account Brain holds persistent memory across five places: the company's CRM (customer relationship management system), support tickets, product usage, calls and Slack. The listing gives the reason: every query is then "grounded in the whole customer relationship rather than one system's view of it." With Cora connected, his question about the client in Claude draws, by Cora's account, on that combined memory instead of the sales record alone.